`disabled` is the state that Anthropic automatically gives a Claude Managed Agents (beta) webhook endpoint in three situations, recording a machine-readable `disabled_reason` each time. The first is a `3xx` response from the endpoint. The second is a URL that resolves to a non-public IP address when Anthropic connects, which takes effect immediately with the reason `auto-disabled: endpoint URL resolved to an invalid address`. The third is deliveries failing continuously for a sustained period. In each case you can fix the cause and re-enable the endpoint in the Claude Console, unless you replaced it with a new endpoint.